A property manager receives a long lease agreement as a PDF. She needs to find the clause about pets, leave a note beside it, and fill in the blank fields for a new tenant, and she wonders whether anything offered for Claude handles all of those jobs in one place.

The Claude plugin marketplace on claude.com lists a plugin called pdf-viewer, described as a way to "Read, annotate, and interact with PDF files". It works through an interactive viewer with five listed features: search, navigation, annotations, form filling and text extraction. Search and navigation fit her hunt for the pet clause, annotations fit her note, and form filling fits the empty tenant fields. Text extraction covers pulling the wording out of the document. To get the plugin, she opens the pdf-viewer listing and selects its "Add to Claude" link, which opens in a new tab.